# Compatibility notes: on-demand compaction alongside other Claude API features

On-demand compaction (beta header `compact-2026-09-04`) replaces a conversation's messages with a summary when the application asks. Several features that an agent may already use change how the request must be prepared.

**Prompt caching** changes the arithmetic for deciding when to compact. `usage.input_tokens` reports just the portion after the last cache breakpoint, so a trigger that ignores `cache_read_input_tokens` and `cache_creation_input_tokens` undercounts. Add both to `input_tokens` and `output_tokens`, or measure the same messages with the token counting endpoint.

**Tool use** constrains timing. When the final `assistant` turn ends in a tool call that has no result yet, the API answers with a 400. Deliver the tool results and then compact.

**Preserved thinking**, on models that have it, adds a prefix check on thinking blocks. A failure reads as a 400 saying that a thinking block is `bound to a different conversation`. Deal with the error in code before compacting.

**Context management** can't share a request with `compaction`. The SDK tool runner, which builds the compaction request from its own parameters, drops `context_management` from it. The runner still can't compact while that field contains a compaction edit, so choose a single kind of compaction for each runner.

**Output controls** are rejected on a summarization call: `stop_sequences`, `output_config.format`, and `tool_choice` of type `any` or `tool`. Hand-written requests must omit them. The tool runner removes them itself and restores them on subsequent requests; a 400 caused by one of them there is resolved by installing the latest SDK version.

Independent of all these, the request needs something to summarize. An empty `messages` list, or one without `user` or `assistant` content, returns 400 `compaction_nothing_to_summarize` until at least one such message is included.